**At what moment does a session budget actually stop work?**

*Experienced with the Messages side, newer to Claude Managed Agents. If I put a budget on a multiagent session, when does it take effect? My alternative is checking `usage` and halting things from my code.*

Choose the budget. A session budget in Managed Agents (beta) is a hard dollar cap enforced at public list rates, and it is the recommended approach over polling `usage` and stopping the session yourself.

The platform prices the session's consumption continuously. Once the list cost reaches the cap, each thread is paused before it makes its next model request, so the check point is the boundary between model requests, thread by thread.

Watch the unit when you set it: the budget's amount is in cents, so "500" means $5.